**Seeing edited widget HTML in Claude Desktop**

Closing the window does not force a fresh load of a changed MCP app widget in Claude Desktop. What does is quitting completely with ⌘Q or Alt+F4 and then starting the app again, which triggers a cold resource re-fetch. The extra step is needed because Desktop holds on to UI resources aggressively. Anthropic's build-mcp-app skill, which guides developers in adding interactive widgets to MCP servers, lists this among its testing instructions.